The ICD-10 MCP Connector validates diagnosis codes for the Prior Authorization Review Skill in anthropics/healthcare. Its tools are `icd10_validate(codes=[...])`, `icd10_get_details(code="...")` and `icd10_search_codes(...)`. The skill instructs Claude to validate every diagnosis code in one batch call first, and then to fetch details for each code, which can be done in parallel:

```python
# Batch validate all codes first
icd10_validate(codes=[])

# Then get details for each code (can be done in parallel)
for code in []:
    icd10_get_details(code=code)
```

The descriptions, billable status and chapter info returned are stored for policy criteria matching.